**Entra error `AADSTS700016`**

`AADSTS700016` at sign-in to the Microsoft 365 connector in Claude Desktop (Claude for Government) means that the **Client ID** or **Tenant ID** on the Config page does not match an application in the selected **Azure cloud**. To fix it, re-check both IDs against the registered application's Overview page in Microsoft Entra. Then confirm that **Azure cloud** on the Config page matches the cloud where the application was registered.